**Phase 8: Revised Project Plan**

Phase 8 of the risk assessment skill in Anthropic's Bio-Research plugin, Revised Project Plan, has Claude help the researcher create a new plan based on the risk analysis. It gives three options:

- **Option A, de-risk the current plan:** reorder experiments to test high-risk assumptions early, add complementary approaches and design multiple-candidate strategies.
- **Option B, reframe the project:** adjust scope while maintaining impact, change the biological system or modify the technical approach.
- **Option C, pick a different project.**